No more than three next steps are offered once payroll is staged, and anything the owner turned down earlier in the session is left out. An owner who was worried about cash can be pointed to `/plan-payroll`, which forecasts and chases invoices before the next run. For the run's effect on the coming 30 days there is `cash-flow-snapshot`, and approaching quarterly estimates or 1099s call for `/tax-prep`. Claude takes these suggestions and limits from payroll-prep, a skill in Anthropic's small-business plugin.